A sports-statistics service plans a rebuild of its registration system and wants Claude to stop offering account creation to people who add its connector while the work is under way. The developer needs to know how to pause the prompt and how early to ask.

That prompt is the **Continue with Claude** dialog box from sign-up from your connector, a feature of the Signing in with Claude beta. To turn the dialog box off for a listing, contact Anthropic support. The change isn't immediate: turning it off takes about 2 hours, the same delay as when the dialog box first reaches users after going **Live**. The developer should send the request before starting the rebuild and allow for those roughly 2 hours, during which people adding the connector may still see the dialog box.